Priya runs operations for a tool rental business whose app is built on Bubble. A customer says a reservation has vanished, and Priya wants to see whether the record exists. She has also noticed leftover logic and data fields from a loyalty program the company dropped.

The Bubble MCP, a beta connection between Claude and Bubble, covers both chores. Users can ask Claude to look up records in their app's development database or its live database. Priya names which of the two she means and asks for the customer's reservation. Users can also ask Claude to clear out workflows and fields they no longer use, so she can request that the loyalty program's leftover workflows and fields be removed. Claude can connect to an app already in the user's Bubble account, so her existing app qualifies.